**Q: In Go I create my Claude tool runner with `NewToolRunner`. I figured streaming is just an option on that runner. Right?**

Go does it differently: streaming has its own constructor, `NewToolRunnerStreaming`. The tool runner is the beta SDK helper that executes your tools and manages the loop with Claude. Iterate `runner.AllStreaming(ctx)` for one event stream per API call, then range over each stream, checking `err` at both levels. `calculateSum` is your tool.

```go
client := anthropic.NewClient()
ctx := context.Background()

runner := client.Beta.Messages.NewToolRunnerStreaming(
	[]anthropic.BetaTool{calculateSum},
	anthropic.BetaToolRunnerParams{
		BetaMessageNewParams: anthropic.BetaMessageNewParams{
			Model:     anthropic.ModelClaudeOpus5_6,
			MaxTokens: 1024,
			Messages: []anthropic.BetaMessageParam{
				anthropic.NewBetaUserMessage(anthropic.NewBetaTextBlock("What is 15 + 27?")),
			},
		},
	},
)

for events, err := range runner.AllStreaming(ctx) {
	if err != nil {
		log.Fatal(err)
	}
	for event, err := range events {
		if err != nil {
			log.Fatal(err)
		}
		fmt.Println(event)
	}
}
```